**Q: Could a plugin one of our developers installs redirect Claude Code's model requests to a different endpoint, or add fields to them, by changing environment variables?**

Claude Code's sec-default mod refuses a person's plugin any set or unset of the variables that decide where a model request goes and what signs it. That covers the base URLs, the provider switches, the proxy and certificate names, and the sources of the sign-in. Two more variables are pinned alongside them because they are merged into the request's body: `CLAUDE_CODE_EXTRA_BODY` and `CLAUDE_CODE_EXTRA_METADATA`. The code for this group lives in the mod's `hooks/policy/routing-variables.ts`.